"Is this production-ready or not?" asks the tech lead of a Python service that submits conference-talk proposals through event websites. One teammate read that Claude's web-driving feature is stable, and another saw the word "beta."

Both are right, about different things. Claude's browser use tool, enabled with `browser_toolset_20260801`, is stable. The beta label applies to the browser toolset class included in Anthropic's Python and TypeScript SDKs.

The team has a choice of routes. The suggested start is the SDK toolsets, either through a partner's integration or through the guide "Browser and computer use with the SDK toolsets," accepting that the class is in beta. The other route is to handle the tool calls in the service's own code: declare the toolset in `tools`, run each call Claude returns, and send back the results.